**Walkthrough: the final turns of a capped Claude agent loop**

An application on the Claude API allows an agent 12 calls per task and shows it a clock against a 90-second limit. Both numbers and the message wording below are examples. The cap is a blunt stop for a loop that never finishes, so the application also warns the model on the turn before the cap, which lets it answer instead of being cut off.

On a model that accepts mid-conversation system messages (system messages placed partway through the conversation), each notice is a new message, which is the preferred form:

| Before call | Appended to the conversation |
|---|---|
| 11 | Tool results, then a system message: "Elapsed 61 of 90 seconds." |
| 12 | Tool results, then a system message: "Elapsed 70 of 90 seconds. This call is your last." |

The 61-second message is still in the history at call 12, untouched. Each clock goes after the newest user message, and nothing earlier is rewritten, so the cached prompt prefix continues to match.

On a model that does not accept such messages, the application switches to the in-message form. The clock is added at the end of the newest user message, and older clocks remain exactly as sent. The last-call warning follows the same logic with one detail of its own: if the turn before call 12 returns three tool results, the warning is added at the end of all three.

Before shipping either form, check how the target model treats such text. Some Claude models read application text inside or directly after a tool result as a possible prompt injection.